Automated response, detection, and real-time visibility for Claude activity can run inside the Falcon platform. The two components that deliver them are Falcon Next-Gen SIEM and Agentic SOAR, fed by CrowdStrike's integration with the Claude Compliance API, Anthropic's interface for monitoring Claude from security tools on Claude Enterprise and Claude Platform. Two other CrowdStrike products, Falcon AIDR and Falcon Shield, will extend that protection later.